**If all my workers are down, won't a new session just fail so that my error handling catches it?**

No. On a self-hosted Managed Agents environment (beta), a queued session waits rather than failing, and staying queued means that no worker is claiming work. Look at the work queue stats instead: `workers_polling` counts workers that polled in the last 30 seconds, and `depth` counts items waiting to be claimed. Run this Python check outside the worker host, with your organization API key:

```python
import os

import anthropic

client = anthropic.Anthropic()

stats = client.beta.environments.work.stats(os.environ["ANTHROPIC_ENVIRONMENT_ID"])
print(f"workers_polling={stats.workers_polling} depth={stats.depth}")
```